**Troubleshooting web access in Claude Desktop's managed configuration**

*A site opens for Claude although `allowedEgressHosts` doesn't list it.* Check `builtinBrowserDefaultDomainPolicy` and `builtinBrowserAllowedDomains`, which govern the built-in browser. Release v20.12914.0 (2026-12-31) changed the `block` policy so that sites in `builtinBrowserAllowedDomains` opened for Claude even when `allowedEgressHosts` left them out.

*An allowed site shows missing pictures or empty frames.* The same release covers this. Where `allowedEgressHosts` lists hosts, such pages load pictures, files and frames only from addresses that the administrator allows, and this holds when a user opens the page too. In the Enterprise Admin Console, look at the site permissions: the allowed and blocked sites come from there, and Claude in Chrome uses them as well.

*One-time sign-in codes are unavailable.* In organizations with the Enterprise Admin Console, v20.24353.0 (2027-01-05) made `builtinBrowserSignInCodesEnabled` follow the One-time sign-in codes switch under **Organization settings > Desktop 3P > Capabilities**. That switch stays off until an administrator turns it on.

*Web fetch fails for one domain in a chat.* Look in `disabledBuiltinTools` for a `WebFetch(domain:…)` entry. Release v20.24353.0 applied these entries to web fetch in chats, tasks and Code sessions.

*A user asks about importing cookies from another browser.* The boolean `builtinBrowserDataImportEnabled` controls that. It shipped in v20.12914.0 together with `mcpFileMentionsEnabled`, which lets members add files with @. Confirm that a JSON configuration uses the JSON names and not the MDM names:

```json
{
  "builtinBrowser": { "dataImportEnabled": true },
  "mcp": { "fileMentionsEnabled": true }
}
```